One vendor sells a contract-negotiation assistant to customers on three deployments: Claude Models on Google Cloud (Google managed), Microsoft Foundry (hosted on Anthropic) and Microsoft Foundry (hosted on Azure). Negotiation threads get very long, and the architect wants a single way to keep them inside the context window.

Threshold compaction has the API summarize older turns when input tokens reach a trigger. All three deployments list exactly one API for it, the Messages API, and its status is beta in each case. Managed Agents, where compaction is always on, is not listed for the feature on any of the three.

The shared design is an opt-in on Messages API requests: the `compact-2026-01-12` beta header and a `compact_20260112` edit in `context_management.edits`. Model lists differ by deployment; Claude Sonnet 5.5 and Claude Haiku 5.5 are among the models supported on all three.